**Two shell lines that recover the session secret from stdin**

Reading the `secret` field from standard input is a step that every spawn script for self-hosted Claude Managed Agents containers has to perform itself:

```bash
#!/bin/bash
ANTHROPIC_WORK_SECRET="$(jq -r '.secret // empty')"
export ANTHROPIC_WORK_SECRET
```

Here `jq` parses the claimed work item, which arrives as JSON, and `export` makes the result available to the container launch that follows. Keep the value out of logs. These lines exist because the host-side poller, `ant beta:worker poll --on-work`, invokes the script once per claimed item without populating `ANTHROPIC_WORK_SECRET`.